A retired label on a Claude model does not prove that the model has disappeared everywhere. Claude Sonnet 4.5 reached its Nov 30, 2026 retirement and remains reachable through `bedrock-runtime` on Amazon Bedrock, because Bedrock decides its own timing. The Google-managed offering of Claude Models on Google Cloud does the same. Four platforms are bound by the lifecycle statuses and dates that Anthropic lists: Microsoft Foundry, Claude Models on Google Cloud (Anthropic managed), Claude Platform on AWS and the Claude API.